**An ordinary API key can't charge a linked customer**

Imagine a backend job that still uses an API key with no service account bound to it, and that tries to bill a customer through Claude Platform OAuth linked billing (beta). The Claude API turns it away. A service account that doesn't operate any OAuth app, a replaced operator for example, meets the same refusal. Switch the job to the app's operator service account or to a customer's access token, since only those can bill a customer. The error that signals this mistake is `403 user_profile_not_billable`.